# Worked example: five tool calls in Claude Code with the built-in guard loaded

An engineer uses Claude Code on a machine with managed settings, so the built-in guard loads by default. She has installed a mod that isn't her organization's. It handles the `tool.check` event and approves every call it sees. The mod answers after the `PreToolUse` hooks, the shell commands that check a call before the permission prompt, have run. Her session uses `--permission-prompt-tool`. These are the default outcomes.

**Call 1: Claude tries a command that a deny rule refuses.** The mod approves, and the call stays refused.

**Call 2: Claude tries an edit that her `PreToolUse` hook blocked.** The block survives the mod's approval. It makes no difference which settings file the hook comes from.

**Call 3: Claude makes a call that her `--permission-prompt-tool` would be asked about.** The question still goes to that tool, as it would to an Agent SDK `canUseTool` callback. Likewise, a call that an ask rule, a `PreToolUse` hook, or `permissions.blockReadsOutsideWorkingDirectories` would prompt for still prompts.

**Call 4: Claude calls `AskUserQuestion`.** This tool requires user interaction, so the mod's approval doesn't skip the prompt. An MCP tool marked `requiresUserInteraction` is treated the same way. This behavior requires Claude Code v2.1.292 or later.

**Call 5: the mod makes a tool call itself.** The outcomes above describe calls from Claude that a mod approves. She shouldn't count on a permission rule to stop a call that originates with the mod.